Helen leads a backend team and is estimating maintenance effort for the coming quarters. One service will call Claude from Rust, and she wants to know whether the official library can be treated as a settled dependency that upgrades without anyone touching the code.

Not yet. The Anthropic SDK for Rust, the `anthropic` crate maintained by Anthropic as of version 0.1.0, is in public beta. It is pre-release software, and as development continues there may be breaking changes that require updates to the code that uses it. The SDK is still the fitting way to reach the Claude API from a Rust application, but Helen should leave room in her estimate for adjusting the service when she upgrades. If her team hits a problem, it can file an issue in the GitHub repository `anthropics/anthropic-sdk-rust`.